One shared function named `restart_everything` closes every maintenance script at a radio station whose playlist server is available to Claude. The station's engineer wants to know which jobs really need a restart.

For an MCP tunnel (research preview on Claude Platform) deployed with Docker Compose, the two routine credential jobs differ.

**Rotating the tunnel token** does end in a restart, of the cloudflared container. After setting the new `TUNNEL_TOKEN`, run this in `mcp-tunnel/`:

```bash
docker compose up -d cloudflared
```

**Renewing the server certificate** needs none. The proxy container polls the file named by `tls.cert_file` in its config (`/data/tls.crt` in the reference setup) and reloads it automatically. This holds whether the certificate came from the setup component's `renew-cert` command with programmatic access or from `openssl` in the manual flow. The engineer can drop the restart call from the certificate script.